# Checklist: verifying access after a custom role migration on Claude Enterprise

On Claude Enterprise plans, custom roles grant features to groups, and they govern members whose role is set to "Custom." After migrating members, work through these checks.

**Allow for the delay.** Role changes may take up to 15 minutes to take effect across the platform, and members may need to refresh their browser to see updated access. A check run immediately after a change can show the old state.

**Spot-check from the admin side.** In Organization settings > Members, open the "⋮" menu on the right side of a member's row and select "View effective role." The modal lists every capability, admin permission, and connector the member has across all their roles. A "Granted by" label names the role that provides each one. Organization settings > Groups offers the same check for a group.

**Test the restricted state.** Log in as a member who should not have a feature such as Cowork, or ask that member to look. The feature should be greyed out with the message "Contact your admin to request access to this feature."

**Test the granted state.** Confirm that a member who should have the feature sees it working normally.

**Cover the edge cases:**
- members in multiple groups
- members with no group
- new members joining via SSO

**Check models, if you configured model access.** Disabled models shouldn't be listed in the model picker, and the effort menu should stop at the role's cap. In the Claude Code CLI, this command returns an error:

```
/model <disabled-model>
```